**A concert calendar, an umlaut and a partner login**

Venues supply the hosts that a concert calendar's agent may read. One venue sends `münchen.example.com`, another includes its login as `user:pass@example.com`, and a third entry has a stray space in the middle. All three are refused.

For the `web_search` and `web_fetch` tools of Claude Managed Agents (beta header `managed-agents-2026-04-01`), each item in `allowed_domains` or `blocked_domains` is a registrable domain name, or a subdomain of one. Its characters are limited to ASCII letters, digits, hyphens, underscores and dots.

- An internationalized name goes in its `xn--` form, called Punycode, which spells it in ASCII: `xn--mnchen-3ya.example.com`.
- Credentials are rejected, so the second entry becomes `example.com`.
- Whitespace is rejected and has to be removed.

A label, meaning one dot-separated part of the name, also cannot start or end with a hyphen, which rules out `-tickets.example.com`. These violations return a 400 `invalid_request_error`.